The datapack-builder skill, part of the investment-banking plugin in Anthropic's financial-services GitHub repository, builds Excel data packs from CIMs (Confidential Information Memorandums), filings and similar materials through a phased workflow. Phase 1 covers document processing and data extraction. It is followed by Phase 2, Data Normalization and Standardization, then Phase 3, Build Excel Workbook, and then Phase 4, Scenario Building. Phase 4 is conditional and applies only if projections are included.